The triage-nda skill, part of the Legal plugin in Anthropic's anthropics/knowledge-work-plugins repository, applies default screening rules when no NDA playbook has been configured in local settings. One of those defaults requires four standard carveouts, which are exclusions from the confidentiality obligations. They cover information that is independently developed, information that is publicly available, information rightfully received from a third party, and disclosure required by law. The skill also tells Claude to note clearly whenever it is using defaults.